To delete a stored SSH password in Claude Desktop, a user opens the SSH connection dialog and selects Forget. From v18.19841.1, released 2026-12-01, the dialog displayed Forget together with Password saved for any connection that had a saved password. A password left over from before the organization disabled saved SSH passwords appeared there too and could be removed the same way.